Priya runs an internal catalog of MCP servers for her company's developers, filled from the MCP Registry. Her script sorts each server's versions alphabetically, and colleagues complain that the order often looks wrong.

Her catalog is an MCP Registry aggregator, and the Registry's versioning guidance covers this case. Aggregators SHOULD attempt to interpret versions as semantic versions whenever that is possible. This is a recommendation (SHOULD), and it is not a hard requirement (MUST). The word "attempt" matters because the Registry recommends semantic versioning to publishers while supporting any version string format. Strings such as `1.0.0` and `2.1.3-alpha` are semantic versions, while `2025-06-18` is allowed but non-semantic. Priya should try the semantic interpretation first and keep a fallback for strings that fail it.

The MCP Registry is currently in preview, so breaking changes or data resets may occur before general availability.